Professionals who want Claude to be a dependable part of their work at every stage, from the first draft through the final deliverable, need more than one-off prompts. Anthropic offers an on-demand session for people ready to make that step. Habits, setups and techniques are its focus, chosen with the stated aim of turning Claude from a helpful tool into a workflow accelerator. The webinar's title is "Best Practices: Claude for Excel and Claude for PowerPoint."